**A user-uploaded file that tells Claude to do something else**

Picture a tool that reads files uploaded by users and passes their contents to Claude through the Claude API. Whoever wrote the file controls those words, and one paragraph could be phrased as a command meant to redirect Claude. Scraped pages, received email and replies from outside APIs carry the same risk. The file's contents belong in the `tool_result` block that answers the tool call, treated as untrusted, and they stay out of the `system` prompt and plain user `text` blocks. This kind of planted instruction is called indirect prompt injection.